Amara edits donor communications for a wildlife charity. Drafts often reach her with the wrong program names or with phrases that the charity has decided never to use, and she wants those caught before she reads them.

Tribe AI's Brand Voice plugin for Claude Cowork addresses this with two consecutive steps in its `/brand-voice:enforce-voice` command. In the first, Claude generates the content while applying four kinds of guidelines: voice, tone, messaging and terminology. In the next, Claude validates the output against the brand's do's and don'ts.

Validation comes after generation and before the content is presented to the user. If the charity's loaded guidelines cover its program names and list the phrases to avoid, a donor letter requested through the command is written under those rules and then checked against the do's and don'ts.